A new HR generalist at a construction company types in an employee's hourly wage and overtime hours, then asks how much the worker is owed. She includes nothing else.

For a back-pay calculation, the wage-hour-qa skill in Anthropic's claude-for-legal employment-legal plugin tells Claude to ask before computing when any of four inputs is missing:

- the bonus breakdown
- whether straight time was paid for the overtime hours
- the willfulness posture
- the state jurisdiction

Each one can move the result. Non-discretionary bonuses raise the FLSA regular rate, prior straight-time pay decides 0.5× versus 1.5×, willfulness sets a 2-year or 3-year lookback, and state law may compound or replace the federal rule. The skill explains the instruction in one line: "A confident wrong number is the worst output this skill can produce."